Most of the time, a Messages API request needs no extra setting for Claude to reason before it answers, because that behavior is the API's default. The exception is a model whose default is off. To get reasoning from such a model, the developer adds one field to the request, with a value that the model accepts. That field is `thinking`, and one of its values looks like this in a request body:

```json
"thinking": {"type": "adaptive"}
```